**Catastrophic removal prompts in Claude Code 2.1.208**

Catastrophic removals, such as `rm -rf ~`, are delete commands that Claude Code prompts about even in auto mode and under `--dangerously-skip-permissions`. The plain form of such a command already prompted. Claude Code 2.1.208 extended the prompt to catastrophic removals in commands that contain `$(…)`, backticks or `<(…)`, so those commands now match the plain form in both modes.